A pull request for a Model Context Protocol (MCP) Specification Enhancement Proposal (SEP) has to link to an earlier discussion, so an author talks about the idea first. That conversation happens in a channel or meeting of the working group responsible for the area. When the topic sits with an interest group, sponsorship still comes from a working group, one that the interest group can launch by using MCP's forming-a-group process.